Sending `@Claude !restart` in a Slack thread doesn't erase the earlier session's transcript, and neither does deleting the thread's first message. Channel-level sessions that get replaced, after roughly an hour of quiet or a day of age, keep their whole transcript too. It goes away through deletion of the channel's or workspace's data, a retention period for sessions, or a Compliance API deletion of the session. Until then, Claude Tag holds the session as archived.